More than twice a customer's normal interval without an order marks that customer as "quiet," and more than three times marks the customer as "gone." Normal interval here means the median gap between that customer's own orders, and the calculation applies only to customers who have placed three or more orders or jobs. These 2× and 3× cutoffs are set by the review-reputation skill in Anthropic's Small Business plugin, in its reference file churn-signals.md.